Keeping the existing text and pictures when rebuilding one's own site depends on WeInc confirming ownership. Once WeInc has confirmed that the website is the user's, the rebuilt version on WeInc retains that content. This rule applies when a user asks Claude to rebuild their site through the Copy Any Design plugin.